# Troubleshooting: an Anthropic Java SDK example won't compile on an older JDK

**Symptom.** You copied an example from the Anthropic Java SDK documentation, which shows how to call the Claude API from Java, and a JDK earlier than 25 rejects the bare `void main()` entry point or the `IO.println()` calls.

**Cause.** Those examples are written as JDK 25 compact source files, a style that uses a bare `void main()` and prints with `IO.println()`. The SDK itself is not the obstacle. It runs on Java 8 or later, and its API calls do not vary between supported JDKs.

**Fix.** Make two edits. Change each `IO.println(...)` to `System.out.println(...)`, and move the body into `public static void main(String[] args)` inside a class. The result looks like this:

```java
import com.anthropic.client.AnthropicClient;
import com.anthropic.client.okhttp.AnthropicOkHttpClient;
import com.anthropic.models.messages.Message;
import com.anthropic.models.messages.MessageCreateParams;
import com.anthropic.models.messages.Model;

public class Main {
    public static void main(String[] args) {
        AnthropicClient client = AnthropicOkHttpClient.fromEnv();

        MessageCreateParams params = MessageCreateParams.builder()
            .maxTokens(1024L)
            .addUserMessage("Hello, Claude")
            .model(Model.CLAUDE_OPUS_5_6)
            .build();

        Message message = client.messages().create(params);

        message.content().forEach(contentBlock ->
            contentBlock.text().ifPresent(textBlock -> System.out.println(textBlock.text())));
    }
}
```

**What stays untouched.** The five imports are the same on every supported JDK: two client types, plus `Message`, `MessageCreateParams` and `Model` from `com.anthropic.models.messages`. The response handling also keeps its shape. It loops over the content blocks of the `Message`, and `ifPresent` runs the print call only for blocks that contain text.